# Review: a teammate's Claude Code Remote Control cheat sheet

A teammate on a Team plan drafted this list of commands to type from the Claude mobile app or claude.ai/code while Remote Control drives a local Claude Code session.

```text
1. /resume          works anywhere
2. /exit            works anywhere
3. /mcp             shows server status
4. /mcp reconnect   always needs a server name
5. /usage-credits   sends a request to the admin
6. /ultrareview     works on any version
```

**Line 1: remove.** `/resume` is local-only, as is `/claude-api`. Claude can still load the `/claude-api` skill automatically from mobile or web, but typing the command fails.

**Line 2: add a condition.** `/exit` and `/reload-plugins` need a session running in an interactive terminal. The other text-output commands (`/compact`, `/clear`, `/context`, `/usage`, `/usage-credits`, `/recap`) don't carry that condition.

**Line 3: true on mobile only.** The app returns a text status summary instead of the picker. The web opens a directory of claude.ai connectors.

**Line 4: wrong.** Without a name, it retries all servers that failed or need authentication. Note too that `reconnect`, `enable`, and `disable` work from both clients when the session is in an interactive terminal.

**Line 5: misleading.** For Team or Enterprise members without billing access, no request goes out from mobile or web. The required confirmation exists only in the interactive CLI, and the command directs you there.

**Line 6: add requirements.** It needs v2.1.345 or later with feature-flag fetching on, and you select **Run ultrareview** when Claude Code asks. `/autofix-pr` has the same requirements: select **Start auto-fix** when the app asks, then give instructions in the cloud session that starts.